**Extra fields when creating a project on Enterprise**

Priya, a consultant at an engineering firm on a Claude Enterprise plan, begins creating a project for a new job and finds fields she must fill in beyond the name, description and visibility. Her finance team had mentioned wanting Claude spending sorted by cost code.

These fields are project tags, a beta feature on Enterprise plans for tracking spend by cost code. When an organization requires project tags, the person creating a project sets a value for every required tag. Priya fills in each one as part of creating the project.

One caution shapes what she types: all users in the organization can see tag names and tag values, so sensitive information should stay out of them. She enters the job's plain cost code as the value, and once the project is set up she can start chatting in it.